**Windows machine or Mac for a memory-mounting worker?**

A team with a Windows machine and a Mac can use only the Mac to mount memory stores for Claude Managed Agents self-hosted sandboxes, which are in beta. The Mac has its own weak spot: on its default case-insensitive volume, paths like `Todo.md` and `todo.md` collide, which is why Anthropic advises a case-sensitive filesystem. The Windows machine is out for a harder reason. The host filesystem has to be POSIX, since the worker can't open memory files without `O_NOFOLLOW`.